Imagine a developer who has three candidate wordings for a product-description prompt and wants to see which one Claude handles best. Each version can be written and tested directly in a web browser. The Anthropic tool made for crafting and testing prompts this way is the Claude Console, and its address is https://platform.claude.com/.